To make a Snowflake SQL API v2 submission idempotent, a client sends a UUID as `requestId`, and adds `retry=true` when the call should be deduplicated against an earlier one with that ID. Getting a `202` back at once takes `async=true`. Receiving SQL NULLs as the string `"null"` takes `nullable=false`, since the default of `true` yields JSON `null`. The snowflake-api skill's reference in Anthropic's claude-tag-plugins repository documents all four as query parameters of `POST /api/v2/statements`.